**Q: Fastest way to get going with Claude for Sheets?**

Make a copy of the template. Anthropic provides a Claude for Sheets template workbook, and copying it is the quick way to start, so you begin from a prepared workbook instead of a blank one. This guidance reflects the Claude documentation as used in the Claude Cookbook guide "Retrieval augmented generation", published July 2, 2024. It appeared there as one of the 100 evaluation questions: the reference answer was to copy Anthropic's template workbook, and the judge, Claude 3.5 Sonnet, accepted a generated answer that began with that same step and then added follow-up steps.